An infrastructure team is starting a new Go service that condenses overnight alerts into a morning digest. The team wants Claude to write the digest, with access governed by Google Cloud IAM in its existing project.

Claude Models on Google Cloud (Anthropic managed), the Anthropic-operated Claude API reached through a Google Cloud project, has a Go client in the `googlecloud` package of the `/v2` module. The client is in beta.

```bash
go get github.com/anthropics/anthropic-sdk-go/v2
```

```go
import "github.com/anthropics/anthropic-sdk-go/v2/googlecloud"

client, err := googlecloud.NewClient(ctx, googlecloud.ClientConfig{})
```

`NewClient` takes a context and a `googlecloud.ClientConfig`. It returns two values, a `*googlecloud.Client` and an error, so the service checks `err` before using `client`. With an empty config, the workspace ID comes from the `ANTHROPIC_GOOGLE_CLOUD_WORKSPACE_ID` environment variable. All of the service's imports of the SDK must use the `/v2` path.